**Sum of runner capacities: host sizing for Claude Code self-hosted environments**

The sum of the runners' capacities is the number that sizes a host running several Claude Code self-hosted runner containers. Each runner counts only its own sessions against `--capacity`, its cap on concurrent sessions. For memory, multiply one session's memory by the sum and add what the host's own processes use. For CPU, multiply one session's CPU request by the sum, or multiply its CPU limit if every session should be able to burst at once. Self-hosted environments are in public beta on Team and Enterprise plans.